Claude 4.6 and later models, together with Claude Mythos Preview, do not support prefilling on the Claude API. Prefilling means that the developer writes the opening text of the `Assistant` turn and Claude continues from it. Two other ways to control the output format take its place on these models. The first is structured outputs, the Claude Platform feature for JSON that follows a schema, which applies only where the model supports it. The second is to state the formatting instructions in the system prompt.